To tell an agent what an Amazon Bedrock memory store holds, write a free-text summary with the agent as the reader, because the agent is shown it in every session that attaches the store. The summary is optional and capped at 1,024 characters. In the Anthropic Terraform provider it belongs in the `description` argument of `anthropic_beta_bedrock_memory_store`, as in `description = "Per-user preferences and project context."`.